Six separate jobs in an Etsy seller's order work each have their own skill in one Claude marketplace plugin. Tracking numbers go to add-tracking, personalization text to check-personalization, monthly reports to month-summary, unshipped orders to orders-to-ship, packing and production lists to packing-list, and buyers' delivery questions to where-is-my-order. The plugin that bundles these six skills is Order Management for Etsy.